**Can the board-minutes skill sit in on our board call and take notes as people talk?**

No, it has no role during the meeting itself. The board-minutes skill in Anthropic's corporate-legal plugin (anthropics/claude-for-legal on GitHub) states that it does not attend the meeting or capture real-time discussion. It drafts the minutes from two inputs: the meeting materials and what the attorney provides. The materials it asks for are the agenda, any pre-read documents, and any board slides or management presentation. Anything said in the room that is not in those materials has to come from the attorney.